A product manager at a small property-management software firm wants her company's assistant to keep working after tenants log off: remembering an open repair ticket from last week and acting on it without anyone watching. She assumes this needs a fundamentally different kind of AI.

William Hu's Claude Platform guide "Building always-on agents," published November 13, 2026, calls what she wants an always-on agent. Such agents run indefinitely and are stateful and proactive: they manage context across sessions and take actions without direct supervision. Underneath, they run on the same core loop as other agents. What differs is the surrounding architecture, built from primitives that control when the agent wakes up, what carries over between runs, and how its work reaches the user. Her team's work lies in that architecture rather than in a new loop.